An epidemiologist counting diagnoses in notes notices that a condition's name appearing on the page proves little. It might be denied, it might be from years ago, or it might belong to the patient's mother. The clinical-note-extract skill, in Anthropic's experimental Claude for Healthcare plugin, handles this by recording an assertion for each finding on three independent axes, following the ConText/ShARe model:

- `presence`: present, absent or possible
- `temporality`: current, historical or hypothetical
- `experiencer`: patient, family_member or other

Because the axes are independent, each finding gets its own setting on all three. The epidemiologist can therefore see separately whether the note affirms the condition, whether it is current, past or only hypothetical, and who experiences it. The plugin is not validated for clinical use.